On an arm64 Linux machine, the packages `qemu-system-arm`, `qemu-efi-aarch64`, and `virtiofsd` supply QEMU and UEFI firmware, while an x86_64 machine uses `qemu-system-x86`, `ovmf`, and `virtiofsd` instead. An Ubuntu 22.04 user won't find a `virtiofsd` package, and on that release the app uses its own bundled copy. These packages are requirements for Cowork, which runs longer agentic tasks in a virtual machine hosted by the beta Claude desktop app for Linux.